A part of the "Ship Your First Managed Agent" workshop counts as done when it passes a test against the live API. Claude Code is instructed to start that test without being asked, repair failures and repeat until the result is PASS rather than FAIL. Afterwards it gives the participant three short bullets: the change it made, the Managed Agents concept behind it, and the place in the dashboard where it shows up. The workshop's CLAUDE.md names the command for this test, with N as the part number:

```
python check.py --part N
```